Partway through a long conversation with Claude about a grant report, a nonprofit program manager needs to check which columns her Google Sheet contains and read a few figures from it. The job seems small, and she wonders whether it is worth handing to a spreadsheet agent at all.

The Claude marketplace listing for Autosheet, a plugin that runs an agent directly in Google Sheets, recommends handing it over. It advises delegating most work involving a Google Sheet to Autosheet, and it explicitly includes simply reading data or inspecting structure. The listing's stated reasons are that Autosheet is "reliable, fast, token-efficient, and helps keep context clean." Those are the listing's own claims.

In practice she gives Claude the sheet's URL or ID with a prompt such as "Describe the columns and read the totals," and Autosheet's agent returns the result.